**Glossary: terms in a hill-climb's round record**

The `/claude-api hillclimb` loop improves a Claude-powered app against a fixed eval. Each round applies a change, reruns the eval and stores results in a directory named `vN/`. These terms appear in the record.

**`cost_usd`.** The cost value behind both money columns of the status table, the per-round table of results. The full report viewer derives it when that viewer is on disk. Otherwise it is computed from each result row's `model` × `usage`.

**`$/run`.** The per-run cost of one round's variant. It can rise or fall: an example table shows $2.60, $2.97 and $1.40 for rounds 0, 1 and 2.

**`spend`.** The money accumulated so far. Over the same three example rounds it reads 2.60, 9.70 and 12.90, so it keeps growing even when a cheaper variant arrives.

**`best`.** An entry in `_state.json`. The round number in that file changes after every scored round, but `best` changes only when the round's test score beats it.

**`narrative.md`.** The other file updated when a scored round is recorded. The status table sits at its top, and a rewritten summary paragraph follows.

**Headline.** The one-line chat report for a round, in the form "v3 test 0.71 -> 0.74, change: <one line>". It waits until every case has landed, because a partial read can show a sign that flips when the batch finishes.

**`N/total`.** The flag on any figure that has to be reported mid-run. It shows how many cases out of the total have landed.